**Optional fields of a `document` block (Claude Messages API)**

Besides `type` and `source`, a `document` content block accepts four optional fields. `title` is a string of 1 to 500 characters, and `context` is a string of at least 1 character. `citations` is an object with an optional boolean named `enabled`. `cache_control` creates a cache control breakpoint at the block.

```json
{
  "type": "document",
  "source": {"type": "url", "url": "https://example.com/report.pdf"},
  "title": "Annual report",
  "context": "Prepared by the sales team",
  "citations": {"enabled": true},
  "cache_control": {"type": "ephemeral"}
}
```